**More calls to answer, or a finished script**

Picture a script that has just received the West region's rows from your client. If it still has regions to query, it stops again and the Claude API returns new `tool_use` blocks made from code. If it has nothing left to ask for, the code execution completes and the model, for example Claude Opus 5.6, carries on with the turn. A client has to be ready for either case each time it sends a result. These are the two possible forms of a continuation response in programmatic tool calling, which works with code execution tool version `code_execution_20260120` or later.